**Which file tripped the scanner? All I got was `scan_invalid_archive`**

*I've reread every skill in my plugin looking for wording the content scan might object to. The Claude Plugins API gives me `errored` with that `reason` and nothing more.*

Stop reading the prose, because the scan never checked what your files say. `scan_invalid_archive` means it refused the version's archive or could not process it, and running it again does not help. The archive needs fixing: change the files, then store a new version.

Two known causes are worth checking. One is very repetitive content. The other is a pair of file paths that differ only in letter case, Unicode normalization, or trailing dots and spaces, such as `Read.md` and `read.md` in a plugin synchronized from Git. For that one, rename one of the files.